Raw meeting media reaches a Zoom Meeting SDK bot in two formats: video arrives as YUV420 frames and audio arrives as PCM data. Each format comes through its own delegate once raw recording has started and the bot has subscribed. The Meeting SDK Bot (Linux) guide in the partner-built Zoom plugin for Claude names them as `IZoomSDKVideoRawDataDelegate` for video and `IZoomSDKAudioRawDataDelegate` for audio.